**Test plan: a provisioning service that fills user vaults**

*Scope.* The service creates credentials in Claude Managed Agents (beta) vaults with the Python SDK. The tests focus on `environment_variable` credentials, where `injection_location` selects whether the secret is substituted into request headers, bodies, or both.

*Baseline call,* with `client` as the SDK client and `vault` as a fresh vault:

```python
env_credential = client.beta.vaults.credentials.create(
    vault_id=vault.id,
    display_name="Notion test key",
    auth={
        "type": "environment_variable",
        "secret_name": "NOTION_API_KEY",
        "secret_value": "ntn_your-secret-here",
        "networking": {"type": "limited", "allowed_hosts": ["api.notion.com"]},
        "injection_location": {"header": True},
    },
)
assert env_credential.auth.type == "environment_variable"
assert env_credential.auth.injection_location.header is True
assert env_credential.auth.injection_location.body is False
```

Both assertions on the location are possible because responses always carry both fields, resolved.

| Case | Variation | Expected result |
| --- | --- | --- |
| 1 | Repeat the baseline in the same vault | 409, since `secret_name` must be unique among active credentials |
| 2 | Add two active MCP credentials with one `mcp_server_url` | 409 on the second |
| 3 | Remove `injection_location` entirely | Created with `header` and `body` both enabled |
| 4 | Set `header` and `body` to `False` | 400, since one location must stay enabled |
| 5 | Send `null` for the object | 400, "omit the field instead" |
| 6 | Send `null` for `body` only | 400, "omit the field instead" |

Run cases 3 to 6 in fresh vaults to avoid the duplicate-key conflict.

*Capacity.* The service must refuse to plan more than 20 credentials for one vault, which is the platform maximum.

*Manual check.* Create one credential in the Claude Console without enabling body injection in the form. Unlike case 3, it should be header-only.